A new advisor going through onboarding in Anthropic's Claude for Financial Advisors plugin can be shown a sample of the kind of question that CAISey, the assistant from CAIS, is able to answer. This demonstration happens only during onboarding and only after the CAIS connection is in place; reading from CAIS at any other time does not produce it. The plugin keeps the instructions for it in `providers/cais/new-advisor-example.md`.